**When tool use stops a turn in a Bedrock Managed Agents session**

A turn in a beta Managed Agents session on Amazon Bedrock can end with no failed request behind it. The agent may have used up its tool-use rounds (each being a tool-calling model response together with executing those tools). Alternatively, too many responses in a row each requested one tool call and hit the model's output or context limit mid-call, so those incomplete calls never ran. In both cases List Events (`GET /anthropic/v1/sessions/{session_id}/events`) returns a `session.error` event holding a `BetaManagedAgentsToolUseLimitReachedErrorObject`. Read its `message` to learn which of the two limits stopped the turn.